Should a messaging bot buffer a user's second and third messages until the Claude Managed Agents agent answers the first? Usually not: the server queues user events and works through them in the order received, so the bot can forward them at once. The bot does need to handle a 400 on `user.message` when the session's stop reason is `requires_action` (blocked on the client) or `budget_reached` (paused at its budget), since only settle events such as `user.tool_confirmation` pass then. Sessions using async tools usually take a message even while waiting on the client.